**Two caching mistakes in a screenshot-driven agent**

One mistake is nesting the cache breakpoint marker too deep. The Claude API does not accept `cache_control` inside the `configs` entry of a toolset member, and the marker has to sit on the toolset entry:

```json
"cache_control": { "type": "ephemeral" }
```

The other mistake is ignoring screenshots when predicting cache hits, since their presence affects the messages level of the prompt cache. These are the two prompt caching considerations for the computer use tool, and a developer enabling caching on such an agent accounts for both.